**How to prepare Claude Code for a Claude Enterprise organization that uses CMEK**

These steps apply once a Claude Enterprise organization adopts customer-managed encryption keys (CMEK), meaning that covered data is encrypted with the organization's own key.

1. **Plan around the CLI.** Claude Code on the CLI is encrypted with your key, message content included.

2. **Move work off Claude Code on the web.** It is off under CMEK. Members can't start new sessions there, and an owner turning the product on doesn't change that.

3. **Decide on Claude Code Desktop.** It starts out off. An owner can enable it for local sessions on the Claude Code page under **Organization settings** in claude.ai.

4. **Adjust pull request workflows.** Code Review is off and won't run on pull requests. Claude Security (beta) is off whatever your organization's settings say.

5. **Drop reports that depend on disabled analytics.** Claude Code contribution metrics from GitHub (beta) and Claude smart reports are both off, regardless of settings.

6. **Check for a gateway.** If Claude Code connects through an LLM gateway or proxy, which means a custom `ANTHROPIC_BASE_URL`, CMEK does not apply to its operational telemetry. To turn that telemetry off, set `DISABLE_TELEMETRY` to `1`:

```bash
export DISABLE_TELEMETRY=1
```

7. **Review anything in beta.** Beta and research preview features might fall outside CMEK coverage and can break in CMEK organizations. Anthropic's list of features that are turned off or changed isn't exhaustive, so go through it with your team before you set up the key.